**Step by step, what goes on during one advisor call in the Claude API?**

*I'm writing up the flow for my team and want the order and block names right.*

With the advisor tool (beta), the executor is the model doing the task and the advisor is the stronger model that it consults. One call has four steps:

1. The executor emits a `server_tool_use` block with `name: "advisor"`.
2. Anthropic runs the advisor model server-side, in a separate inference pass, and hands it the executor's transcript.
3. The advice goes back to the executor as an `advisor_tool_result` block.
4. The executor resumes generating, informed by that advice.

For your write-up, the two block names mark the boundaries: `server_tool_use` opens the consultation and `advisor_tool_result` carries its outcome.